**Q: My Claude Sonnet 5.5 replies get cut off partway. I'm not even getting any thinking text back, and my `max_tokens` was always plenty for the answer alone. What's eating it?**

Thinking is the likely cause. On Claude Sonnet 5.5, thinking counts toward `max_tokens` whether or not the thinking content is returned to you. A limit that you sized for a request with no thinking can therefore run out before the reply finishes.

Size `max_tokens` to cover both the thinking and the reply you expect. For agentic coding, set it to 128,000, the maximum for Claude Sonnet 5.5, and stream the response. The request field looks like this:

```json
"max_tokens": 128000
```